**Our automation has nobody around to answer prompts. Can I tell mcpdo up front that the MCP server shouldn't ask any questions?**

Yes, with the `--elicit` flag at connect time. Elicitation is the mechanism by which an MCP server asks a question mid-call, and `--elicit off` keeps the server from asking at all:

```bash
mcpdo connect my-server --elicit off
```

The other values choose which modes the experimental `mcpdo` client advertises to the server. `--elicit url` advertises URL mode, where the user is given a link, and `--elicit form` advertises form mode, where the user fills in fields. `--elicit both` advertises the two together and is the default, so a connection made without the flag can receive either kind of question.